**Representing a binary file's contents as an MCP resource**

*My MCP server exposes some files that aren't text, PNGs mostly. What structure holds their contents?*

Use `BlobResourceContents`. In the Model Context Protocol 2026-07-28 schema it is the type for a resource's binary contents, and two fields are required: `uri`, the resource's URI, and `blob`, a base64-encoded string representing the item's binary data. You can add `mimeType` when the type is known, plus `_meta`.

```json
{
  "uri": "file:///example.png",
  "mimeType": "image/png",
  "blob": "<base64>"
}
```

The payload field is named `blob` here, not `data` as in `ImageContent`, and the interface has no `type` field. Its counterpart for textual items is `TextResourceContents`, whose `text` field must only be set if the item can actually be represented as text.